An agent is told where an uploaded spreadsheet lives through the chat message itself in the assistant-ui × Claude Managed Agents quickstart: the message carries the exact path at which the file was mounted in the container. Those two values, the real mount location and the announced one, must never differ by a character. For files going back to the user, the rule is about location. To appear as a download chip, a deliverable the agent writes belongs in `/mnt/session/outputs/`.